**Asking Claude Code for input in the middle of an MCP task**

A Model Context Protocol (MCP) server sometimes needs an answer before a long-running task can go on. It lists its requests in `inputRequests`, giving each one a key of its choosing and a value shaped `{ method, params }`. The replies come back through `tasks/update` as `{ taskId, inputResponses }`, filed under matching keys. Each key is answered a single time, and keys past the sixteenth in one task are ignored. Claude Code looks at these requests when the `tasks/get` response sets `status` to `input_required`.